Signing in with `ant auth login` is enough for a Claude SDK or the `ant` CLI, since both look up the saved access token without help. With cURL, the token has to be handed over explicitly, once per request to the Claude API. It travels as a bearer credential in the `Authorization` header, and the command that fills it in is `ant auth print-credentials` with the `--access-token` flag:

```bash
-H "Authorization: Bearer $(ant auth print-credentials --access-token)"
```